Interpolated IDs and conditional sections are two ways that a system prompt splits the Claude API prompt cache into separate prefixes. Both appear in this Python example:

```python
system = f"User: {user_id}\n" + instructions
if flag:
    system += extra_rules
```

The f-string gives every user a personal prefix, so users can't share a cache entry, and a session ID would do the same. The `if flag:` branch creates a distinct prefix for each combination of flags.